A mobile developer at a travel startup is tired of explaining the same naming rules and the same odd build trap to her AI coding tool at the start of each conversation. She wants to write them down once.

In Claude Code, CLAUDE.md files serve this purpose. They are special files that Claude automatically pulls into context when starting a new conversation. Anthropic's guide "Scaling agentic coding across your organization" recommends that pilot users, the first group of developers in a rollout, use these files to document coding standards, outline gotchas and highlight best practices.

The guide adds a reminder: take time to iterate on CLAUDE.md files as on any other agentic prompt, because "the devil is in the details." She writes a first version with her naming rules and the build trap, then keeps revising it.